Related chats, custom instructions, knowledge base content, and attached files or text documents are what a claude.ai project bundles together. A Claude Enterprise organization can inspect projects through the Compliance API without a separate set of calls for the new projects experience, in which Claude carries out the work in remote sessions. Both kinds are served by the same endpoints. Enumerate projects with List projects, look at one with Get project details, see what is attached with List project attachments, and read a plain-text document with Get project document content.